**"Customized deployments" steps by platform**

The "Customized deployments" steps are additional instructions for preparing an upgrade of self-hosted Claude Managed Agents. What triggers them depends on the platform.

- Kubernetes deployments follow them when they use the egress gateway, their own sandbox image, the Files API, or a separate database role for migrations.
- Docker Compose deployments follow them when they use agent identity or a separate database role for migrations.

The separate migration role is the one item found on both lists.